"Allow for a CA that you have no record of" is a narrow exception in the Claude Enterprise MCP tunnel leak check. It needs three things at once: one of the cases for adding an unprinted old or new certificate authority (CA) applies, a return to the old CA included; a running proxy might still serve that CA; and its fingerprint is not in your records. Such a CA then accounts for one certificate in the comparison. The Owner revokes no certificate on the tunnel, contacts your Anthropic account team, and still checks the tokens.